The last entry in a closed matter's `history.md` tells later readers what happened and on what terms, what it finally cost, and how that compares with the exposure range recorded at intake in `matter.md`. It adds reserve accuracy where applicable, a short honest set of lessons, and any related document provided. The heading takes the form `## [YYYY-MM-DD] — Matter closed: [resolution-type]`. Appending this entry is the work of the matter-close skill, from the litigation-legal plugin in Anthropic's claude-for-legal repository.